Local-only commits and uncommitted changes can be missing from a Claude Code cloud session launched with `claude --cloud`, even though the launch succeeded. This happens when the session begins somewhere other than your branch: at the repository's default branch, or at a commit from the branch's history that was pushed. The terminal output tells you which one was used, in a line that opens with `Branch <name> is not on GitHub`.